**Q: A colleague says API calls funded by our Claude Max plan credits run under separate, looser limits than paid calls do. Any truth to that?**

Your colleague is mistaken. The API credits included with Claude Max, Ultra, and Team plans don't alter how rate limits and spend limits operate for the linked Claude Console organization.

The clearest case is the monthly spend cap, the organization's ceiling on monthly spending. Usage paid for with plan credits counts toward that cap. If an app consumes $40 USD of included credits, that $40 USD is counted against the cap.

What linking can change is the usage tier: a linked organization moves up to at least Start, or at least Build when its monthly credits are over $200 USD.